AI Fluency for Scientists, a beta course on Claude Academy, is aimed at working scientists in the life sciences, whether their work is at the bench, computational or clinical. Learners need no prior AI experience. A single lesson takes between 2 and 7 minutes, and most of the lessons are hands-on exercises carried out in Claude.